**Worked example: a GitHub Actions workload under Workload Identity Federation**

Consider a two-person startup whose GitHub Actions job calls the Claude API. Anthropic names this kind of team as one end of the range that Workload Identity Federation (WIF) serves, with enterprises that have detailed credential policies at the other end. In both cases the aim, as Anthropic puts it, is to authenticate with the Claude Platform the same way as with the rest of the stack.

**Starting identity.** The job already has a GitHub Actions token, and WIF accepts that as the workload's identity. A workload elsewhere could instead use an AWS IAM role, a GCP or Kubernetes service account, an Azure managed identity, Okta, or another OIDC-compliant provider.

**Setup.** One of the founders opens the Claude Console and follows its guided flow for configuring workload identities. The flow validates each step. It ends with a test command, which confirms that the workload can authenticate.

**Binding.** Before any access is granted, a federation rule ties the job's external identity to a service account, which is the workload's own identity on the Claude Platform.

**A run.** The job requests access. The Claude Platform verifies its signed OIDC token and compares the token's claims with the startup's federation rules. It then issues a short-lived access token, bounded by the roles that the service account holds.

**The record.** Afterward, the founders can look in their audit logs. Every exchange and every request is recorded there against the service account that the job is bound to.